When users arrive, depart or change video or audio status in a Zoom Video SDK session, the Zoom plugin's Linux `BotDelegate` example is handed a helper object together with an `IVideoSDKVector<IZoomVideoSDKUser*>* userList`. An `IZoomVideoSDKUserHelper*` goes to `onUserJoin` and `onUserLeave`. Video status changes bring an `IZoomVideoSDKVideoHelper*` to `onUserVideoStatusChanged`, and audio status changes bring an `IZoomVideoSDKAudioHelper*` to `onUserAudioStatusChanged`.

```cpp
virtual void onUserJoin(IZoomVideoSDKUserHelper* pUserHelper,
                       IVideoSDKVector<IZoomVideoSDKUser*>* userList) override;
virtual void onUserAudioStatusChanged(IZoomVideoSDKAudioHelper* pAudioHelper,
                                     IVideoSDKVector<IZoomVideoSDKUser*>* userList) override;
```